"Wasn't the whole point to get the note during the deploy?" A trainee at a hotel housekeeping software company asked this after her pretend deploy wrapped up while the release note was still unwritten. She was working through the async tools tutorial for Claude Managed Agents, a beta feature, in Python with an agent on `claude-opus-5-6`.

The explanation is in the placeholder that imitates deployment code:

```python
def run_deploy(tool_input: dict[str, object]) -> str:
    time.sleep(2)
    if "branch" not in tool_input:
        raise ValueError("branch is required")
    return "Deployed to staging."
```

This stand-in pauses for just 2 seconds. The client starts it in the background, sends the request for a draft, and posts the tool result once the pause ends. With so short a wait, the deploy can finish before the agent has written the draft. To give the draft time to come first, she can sleep for 60 seconds instead and run again with a new session.